**Update Bundle (Claude Tag, beta Organization API)**

Update Bundle changes the name, description, or instructions of a Claude Tag Bundle, the object that holds Plugins, repository access, credentials, and domains for Slack channels and workspaces. It belongs to Anthropic's beta Organization API.

```
POST /v1/organizations/claude_tag/bundles/{bundle_id}
```

The update is partial, so any field omitted from the request keeps its current value. Omitting a field therefore never clears it. To clear `description` or `instructions`, the caller sends null or an empty string as that field's value.